To stop offering `get_weather` to `claude-opus-5-6` without losing prompt cache hits, a Python developer keeps the declaration in `tools` exactly as it was and appends a system message after the user turn. The call goes through `client.beta.messages.create` with `betas=["inline-tools-2026-09-15"]`, since mid-conversation tool changes are in beta. The appended message names the tool in a `tool_removal` block, which leaves prior turns byte-identical:

```python
messages = [
    {"role": "user", "content": "Say OK."},
    {
        "role": "system",
        "content": [
            {
                "type": "tool_removal",
                "tool": {"type": "tool_reference", "name": "get_weather"},
            },
        ],
    },
]
```